A mobile app developer keeps several Claude Code agents working in the background. She had two annoyances: after each Claude Code update, opening one of those agents meant waiting while it caught up, and she wanted a way to clear finished work from her list for good.

Claude Code 2.1.206 addressed both. Background agents now upgrade to a new version in the background right after a Claude Code update. Previously the session paid for a slow stale-session upgrade at the moment she attached to it.

For cleanup, the agents view is the list of sessions shown by this command:

```
claude agents
```

Since 2.1.206, pressing Ctrl+X in that view permanently removes a completed session. The release also stopped sessions from rendering twice and made deleted background jobs stay deleted.